**Q: Am I right that none of the Zoom group scopes come without a suffix? I couldn't find a bare `group:read:group` anywhere.**

You're right. The partner-built Zoom plugin for Claude, in the anthropics/knowledge-work-plugins repository, has a granular OAuth scopes reference that lists Zoom User Groups endpoints only with `:admin` and `:master` suffixes. Getting a group, for example, appears as `group:read:group:admin` and `group:read:group:master`, with no unsuffixed version. One Groups endpoint breaks the two-variant pattern: "Add group admins" lists only `group:write:administrator:admin` and has no `:master` entry. It is still suffixed, so your observation holds across the whole Groups table.